**Citations and pointers in place of copied text**

For copyright reasons, a differentiated social studies lesson should direct teachers and students to primary sources through citations and pointers only. Copying primary source text word for word is ruled out, as is copying a curriculum's descriptions of its source sets. Student-facing analysis tasks have to be original work. Claude receives this instruction from `references/social_studies.md`, the file loaded for social studies lessons by the `k12-lesson-differentiation` skill in anthropics/k12-teacher-skills.